Before each release, Hassan checks the tools that he wrote for his Claude agent by typing test questions into a chat, one after another, and noting the results on paper. It takes an afternoon, and he never runs quite the same questions twice.

An evaluation, or repeatable test of how an agent performs, replaces that habit. The Claude Cookbook recipe "Tool evaluation", published in September 2025, runs parallel agent evaluations on tools independently, working from evaluation task files. For Hassan, the test questions would live in task files and no longer in his head, and the evaluations would run in parallel where he now goes one at a time. The recipe is in the Evals category at platform.claude.com/cookbook.